366 days is the longest period that one request for organization activity summaries can cover, and 366 is therefore also the most daily entries that come back. The limit is measured between the `starting_date` and `ending_date` query parameters. It belongs to the Claude API's Get Activity Summaries endpoint (`GET /v1/organizations/analytics/summaries`), a beta endpoint that Claude Enterprise organizations call with a key carrying the `read:analytics` scope.